Amara, a consultant learning the Claude Agent SDK through Anthropic's Agent SDK workshop, replaced the starter system prompt with her own wording. Her agent's tools are all enabled, yet it answers without looking anything up.

Enabling a tool only makes it available, and the model decides whether to use it. It may skip tools when the request doesn't need them, as with "say hi", so a fair test asks for something that requires a lookup. It may also skip them when the system prompt doesn't encourage tool use. The workshop's starter prompts include that nudge, and Amara's rewrite may have dropped it.

She can put the encouragement back into her system prompt and be explicit in requests, for example "Use your research tools to find..." or "Delegate the research to the researcher sub-agent."